Suppose you hold a file of Access Transparency events, perhaps your own export or a sample from an auditor, and want proof that each one remains committed in Anthropic's transparency log (beta) under the current checkpoint, the log's latest signed statement. The command for that is `axt-verify events FILE`, which leaves the state file alone and does not read the Activity Feed. If you want only to verify the checkpoint and confirm that the log is append-only, with no event checks, use `axt-verify checkpoint`.